Designers at a landscaping company share garden photos with Claude in cloud Cowork sessions, and a developer wants a gallery that pairs each photo with Claude's reasoning about it. He searches the downloaded conversation for pictures and finds none.

His download is working as designed. The Compliance API, available to Claude Enterprise organizations, returns a cloud session's transcript from `GET /v1/compliance/apps/sessions/remote/{session_id}/messages`. That transcript holds user prompts, assistant responses, tool calls and tool results, expressed as `text`, `tool_use` and `tool_result` blocks. Images are not included, and neither are thinking blocks.

The gallery therefore has to be built around text and tool activity. Two captions should also be avoided. "Everything Claude saw" is wrong because a transcript does not include every message that Claude received. "Written by the designer" is unsafe because not every `user` message is from a person.